**Q: Our key endpoint was down, and now `jwks_polling_disabled_at` has a value on our Anthropic federation issuer. How do we recover?**

That attribute, shown by the Anthropic Terraform provider's `anthropic_federation_issuers` data source, means that Anthropic's JWKS (JSON Web Key Set) poller has paused polling for the issuer after repeated fetch failures.

Fix the upstream JWKS endpoint first. Then re-enable polling by sending `jwks_polling_disabled: false` via the issuer update endpoint, which is a POST.

One restriction applies to OAuth callers. If the issuer backs a rule with any scope other than `workspace:developer` or `workspace:inference`, an OAuth caller cannot send this field, and you must use a Console session instead.